**Decision guide: is it time to revoke the old CA on a Claude Enterprise MCP tunnel?**

You are switching an MCP tunnel install to a certificate authority (CA) that setup added after the stored one was lost. Revoking a CA makes requests fail immediately on any install still using it, so answer these questions in order. An Owner here means a user with the Owner or Primary Owner role in claude.ai. For research preview tunnels, the guide holds only on release 3.0.0 or later.

| Question | If yes | If no |
|---|---|---|
| Did `openssl verify` print `OK`, showing that the stored CA signed the stored server certificate? | Serve the new certificate. | Stop, and revoke nothing. |
| Does the install's printed CA fingerprint match the CA that setup added, as compared by an Owner? | Continue. | Revoke nothing, and replace the CA that setup created. |
| On Helm, are all old pods gone? On Docker Compose, does every added host have the new server certificate? | Test the tunnel with a tool call. | Hold the test until they are. |
| Did the tool call test pass? | Move on to revocation. | Keep the old CA. |

Once the test passes, follow the procedure for revoking an unused certificate. In it you list the CAs that the tunnel's installs use, and an Owner compares that list with the unrevoked entries under **Certificates**. The old CA is the entry your list lacks.

The setup token needs revoking too. An Owner revokes every setup token obtained for this install under **Setup tokens**, skipping those already revoked. Helm users also delete any `tunnel-setup` Secret.